**Decision guide: can this Cowork connector number go in a trend report?**

Use these questions before charting connector metrics from the Claude Enterprise Analytics API for a Claude Enterprise organization. They matter most if you run Cowork cloud sessions, meaning sessions hosted in Anthropic-managed environments.

**Are you charting `connectors_used_count` from user activity?** Check whether the range crosses November 9, 2026. If it does, split the chart there. Days before it omit most successful cloud-session calls and will not be restated, so the count rises with no real growth. This holds in `cowork_metrics` and in `chat_cowork_unified_metrics.sessions` (the Chat and Cowork unified figures). Treat the latest available day as provisional until the next day's data lands.

**Are you charting `distinct_connectors_used_count`, `distinct_user_count` or `unclassified_call_count`?** The split date is December 14, 2026. Earlier values exclude most cloud connector use and stay as they are. A day with calls but zero distinct connectors for a user is possible in that earlier period.

**Are you charting `read_call_count` or `write_call_count`?** Split at December 14 too. A decline there can come from calls moving to `unclassified_call_count`.

**Does your organization use customer-managed encryption keys, or another data-handling restriction?** Then `distinct_connectors_used_count`, `distinct_user_count` and `unclassified_call_count` can run low on every date, and splitting the range does not fix it. This applies under some of those other restrictions, so ask your Anthropic account team if you are unsure of your status.

**Are you charting `distinct_session_connector_used_count` from connector usage?** Label it as possibly incomplete for any period. Many cloud sessions can be missing from it in either of the two objects named above.